**A complete `values.yaml` as the input to every upgrade**

`values.yaml` should hold the full configuration of an MCP tunnel deployed with the Anthropic Helm chart, and upgrades should read from it with `-f values.yaml`. Relying on the `--reuse-values` flag is discouraged: Helm's deep-merge behavior can fail to remove routes that were deleted, and it fails silently. MCP tunnels on Claude Platform are in research preview.

```bash
helm upgrade mcp-tunnel \
  oci://us-docker.pkg.dev/anthropic-public-registry/charts/mcp-tunnel \
  --version 2.1.0 \
  -n mcp-tunnel \
  -f values.yaml
```